**Q: I've never built a chatbot before and there are so many Zoom Team Chat examples out there. Which one should I open first?**

Open chatbot-nodejs-quickstart, at github.com/zoom/chatbot-nodejs-quickstart. That is the advice in the Team Chat samples reference (`samples.md`) of the Zoom plugin for Claude, which sits in the partner-built folder of Anthropic's knowledge-work-plugins repository. The reference compares 10 official Zoom samples, marks this one "Start here", and recommends it for first-time chatbot developers. It is also the only one of the 10 that gets the one-star Beginner rating; the other nine are rated Intermediate or Advanced. The quickstart is a Node.js tutorial series, so it walks from setup through to advanced features.